What colleagues wrote, what was saved before access began, and what was noted on accepted risks all become readable once a member gets **Can view** or **Can manage** through a custom role for claude.ai's Security posture page. That member sees each comment the page displays to an Owner. The last category, a comment on an accepted risk for an automatic control or an information-only control, is what the page labels a "reason".